The HR summary is one of the audience summaries defined by the internal-investigation skill in Anthropic's employment-legal plugin, from the claude-for-legal repository. It has three parts: a factual account of what happened, containing no legal analysis; a finding on each allegation, stated as Sustained, Not Sustained or Inconclusive; and a recommended action. Its header reads "Confidential — HR Use Only — Do Not Distribute".